**Q: I installed the TRES Finance plugin for Claude Code and noticed a skill called tres-tx-story. What does it do?**

`tres-tx-story`, titled TRES Transaction Story, analyzes a blockchain transaction starting from its hash. It belongs to the TRES Finance plugin for Claude Code, which covers blockchain accounting workflows, ledger management and transaction analysis. The skill works in three stages. First it fetches the transaction from TRES Finance. Next it renders a flow diagram that shows all of the asset movements in that transaction. Last, it explains in plain English what happened. You supply the hash, and you get back both a picture of where the assets went and a written account of it.